When a plugin archive download fails with HTTP 403, the response body may carry `sandbox_egress_restricted`; when it fails with HTTP 400, the code may be `cmek_key_disabled` or `cmek_key_network_blocked`. A client tells them apart by reading the field `error.details.error_code`. General HTTP errors remain possible alongside these three. All of this describes `GET /v1/organizations/plugins/{plugin_id}/versions/{version}/content`, the Download Plugin Version Archive endpoint of Anthropic's Claude Enterprise Plugins API.